"Conditional details" is the third progressive disclosure pattern described by the skill-creator skill in Anthropic's financial-services repository. Progressive disclosure loads a skill's content into context in stages, and this pattern shows basic content in SKILL.md while linking to advanced content. The example is a DOCX skill:

```markdown
# DOCX Processing

## Creating documents

Use docx-js for new documents. See [DOCX-JS.md](DOCX-JS.md).

## Editing documents

For simple edits, modify the XML directly.

**For tracked changes**: See [REDLINING.md](REDLINING.md)
**For OOXML details**: See [OOXML.md](OOXML.md)
```

REDLINING.md and OOXML.md are to be read only when the user needs those features.